CI pipelines and smoke tests need a way to exercise an MCP server without a UI. To confirm which tools a local server exposes, run `npx @modelcontextprotocol/inspector --cli http://localhost:3000/mcp --transport http --method tools/list`. To invoke a tool, change the ending to `--method tools/call --tool-name search_items --tool-arg query=test`, where `search_items` is the example tool in Anthropic's `build-mcp-server` scaffold. Both commands use the command-line mode of the MCP Inspector.